Themba Nair runs an MCP server for a monitoring product and wants customers to hear about new alerts the moment they happen. One customer connects through Kody, a platform that manages or routes connections between Model Context Protocol clients and servers, and Themba had planned to have alerts pushed to everyone.

The official MCP Events extension (`io.modelcontextprotocol/events`) lets a client subscribe to upstream events and receive them by poll, push or webhook. The community-maintained MCP Extension Support Matrix lists Kody's Events support as "Poll, webhook". An entry that names modes means the client supports only those, so push is not among Kody's modes. For that customer, Themba should rely on poll or webhook delivery. Most listed Events implementations predate SEP-3415 reaching Final and follow the draft specification.